A weekend job that writes descriptions for an old photo catalog has no user watching and no one expecting the results at a given hour. Speeding it up is the wrong project, so it falls outside latency optimization on the Claude API. For work with nobody waiting, look at cost optimization, run as `cost-optimize`, and at Batch Processing.